**Hook configuration levels (Claude Code)**

A hook configuration in Claude Code describes a user-defined handler that runs automatically during Claude Code's lifecycle. It has three levels:

- **Hook event**: the lifecycle point, such as before a tool runs or at session start.
- **Matcher**: a filter that decides which events fire the hook.
- **Hook handler**: what runs, such as a shell command or an HTTP endpoint.